# Worked Example: Equipping Claude Tag for an Incident Channel

An engineering team wants Claude to help in its Slack incident channel. The team uses Sentry and Datadog for monitoring, Linear for tickets, and Snowflake as its data warehouse. Their admin plans the Claude Tag connectors, each of which gives Claude its own credential for one tool.

**Monitoring.** Sentry and Datadog, connected with read access, supply logs, metrics, and errors for debugging and incident work. Both products have native service accounts, so the admin creates a service account in each tool's admin area, scopes it to the project or a read-only role, and uses its API key.

**Tickets.** Linear has no service accounts. The admin creates a dedicated user seat for the agent and takes a personal access token from that seat. Issue trackers are connected with read and write access, which lets Claude file tickets and post status updates in Linear itself. Asana would follow the same seat-and-token pattern.

**Warehouse.** Snowflake also has native service accounts, so it follows the Datadog pattern with read access. Claude can then answer data questions with charts in the thread and produce recurring reports.

**The gap.** A typical incident question is whether the deploy for a given ticket raised the error rate. Read-only connectors are most useful in combination, and an answer joining the ticket, the deploy, and the error rate needs all three systems connected. The admin therefore adds the system that records deploys to the plan as well.